**What does the Slack plugin's `draft-announcement` command actually do?**

It writes a well-formatted Slack announcement and saves it as a draft in Slack. The command belongs to the partner-built Slack plugin in the GitHub repository anthropics/knowledge-work-plugins, where it is defined in `partner-built/slack/commands/draft-announcement.md`. Its input is the topic or context you supply, which reaches the command as `$ARGUMENTS`. The file's own one-line description reads: "Draft a well-formatted Slack announcement and save it as a draft". The result is therefore a draft waiting in Slack, built from whatever topic or background you passed in.